**ECDSA P-384 keys for MCP Registry DNS authentication**

The ECDSA P-384 codepath produces a key pair and a `k=ecdsap384` TXT record for DNS authentication to the official Model Context Protocol (MCP) Registry, currently in preview. It generates the key on the `secp384r1` curve, then extracts the compressed public key and encodes it in base64. The resulting record goes on the domain apex.

```bash
MY_DOMAIN="example.com"
openssl genpkey -algorithm EC -pkeyopt ec_paramgen_curve:secp384r1 -out key.pem
PUBLIC_KEY="$(openssl ec -in key.pem -text -noout -conv_form compressed | grep -A4 "pub:" | tail -n +2 | tr -d ' :\n' | xxd -r -p | base64)"
echo "${MY_DOMAIN}. IN TXT \"v=MCPv1; k=ecdsap384; p=${PUBLIC_KEY}\""
```